In a large codebase written in a typed language, Rafael asks Claude Code where a method called `process` is defined. Claude greps, gets a pile of loose matches, and opens file after file before finding the right one.

That pattern, Claude reading many files to find where a symbol is defined or used, is the trigger for code intelligence. Code intelligence connects Claude to a language server, which supplies symbol-level navigation and diagnostics such as live type errors. With it, Claude can jump to a symbol's definition instead of reading the whole file. It suits typed languages and large codebases where grep is slow or imprecise, which describes Rafael's project on both counts.

To get it, he installs a code intelligence plugin for his language in Claude Code.